Priya maintains the Windows software that a fitness studio uses for online classes on Zoom. She wants it to post "five-minute break" where the whole class can read it, yet the recipient setting seems to want one person's number.

In the partner-built Zoom plugin from Anthropic's knowledge-work-plugins repository, the Windows Meeting SDK chat example shows the convention in its `sendMessageToAll` function. On the `IChatMsgInfoBuilder`, the object that assembles a message, the receiver value 0 means everyone. The example pairs `SetReceiver(0)` with `SetMessageType(SDKChatMessageType_To_All)`, the message type for all participants. After those two calls, `Build()` creates the message and the chat controller's `SendChatMsgTo` sends it.

```cpp
builder->SetContent(message);
builder->SetReceiver(0);  // 0 = everyone
builder->SetMessageType(SDKChatMessageType_To_All);

IChatMsgInfo* msgInfo = builder->Build();
if (msgInfo) {
    SDKError err = g_chatController->SendChatMsgTo(msgInfo);
}
```